# Code review: inference fields in a Claude Desktop configuration template

A pull request adds a reference template of Claude Desktop inference fields in JSON, the format for local-file or bootstrap remote configuration. The author translated it by hand from MDM key names.

```json
{
  "inference": {
    "awsCliPath": "<string>",
    "timeoutSec": "<integer>",
    "credential": {
      "customHeaders": "<object>",
      "inferenceFoundryTenantId": "<string>",
      "clientId": "<string>"
    }
  }
}
```

**`awsCliPath` is missing its parent.** `inferenceBedrockAwsCliPath`, the AWS CLI path added in v1.13576.0 (2026-06-16), maps to `inference.awsEnv.awsCliPath`.

**`timeoutSec` is too high in the tree.** The credential helper timeout, `inferenceCredentialHelperTimeoutSec` from v1.8089.0 (2026-05-19), belongs in `credential`. Its companion from v1.10628.0 (2026-06-02), `inferenceCredentialHelperSilentRefreshEnabled`, goes there too as `silentRefreshEnabled`; it re-runs the helper for silent refresh.

**`customHeaders` is too low.** `inferenceCustomHeaders` maps to `inference.customHeaders`. Release v1.8089.0 renamed it from `inferenceGatewayHeaders`, so older profiles may show the earlier name. The Claude API key from that release, `inferenceAnthropicApiKey`, does go inside `credential`, as `apiKey`.

**An MDM name leaked into the JSON.** The Entra ID tenant ID, `inferenceFoundryTenantId`, is `tenantId` here. The `clientId` field is already right for `inferenceFoundryClientId`. Both strings shipped in v1.9255.0 (2026-05-26).

The corrected template covers several providers and shows paths only:

```json
{
  "inference": {
    "awsEnv": { "awsCliPath": "<string>" },
    "customHeaders": "<object>",
    "credential": {
      "apiKey": "<string>",
      "timeoutSec": "<integer>",
      "silentRefreshEnabled": "<boolean>",
      "tenantId": "<string>",
      "clientId": "<string>"
    }
  }
}
```